**Q: Each result from `anthropic_beta_tunnel_certificates` has two ID fields. Which one is the certificate and which one is the tunnel?**

The `id` attribute is the certificate. In the `items` returned by this data source in the Anthropic Terraform provider, `id` is the certificate's unique identifier, and it is prefixed with `tcrt_`. The `tunnel_id` attribute is the ID of the tunnel that the certificate is registered against.

Prefixes make the two easy to tell apart: certificate IDs start with `tcrt_`, while tunnel IDs have the form `tnl_...`. Note that `tunnel_id` appears at two levels. It is the required argument you pass to the data source, and it is also a read-only attribute on each returned item.